# The `Client` Object in the TypeScript MCP SDK

A program that uses a Model Context Protocol (MCP) server reaches it through one object. In the TypeScript MCP SDK, version 2.0.0 or higher, that object is `Client`, and both listing the server's tools and calling a tool are methods on it.

`Client` comes from the package `@modelcontextprotocol/client`, along with `ProtocolError` and the type `CallToolResult`. `StdioClientTransport`, the transport for servers launched as a subprocess and reached over stdio, has its own import path:

```typescript
import { Client, ProtocolError } from "@modelcontextprotocol/client";
import type { CallToolResult } from "@modelcontextprotocol/client";
import { StdioClientTransport } from "@modelcontextprotocol/client/stdio";
```

The constructor takes two arguments: the client's name and version, followed by options. The chatbot in the MCP client tutorial builds its `Client` inside a wrapper class called `MCPClient`:

```typescript
class MCPClient {
  private mcp: Client;
  private transport: StdioClientTransport | null = null;
  private tools: Anthropic.Tool[] = [];
  private messages: Anthropic.MessageParam[] = [];

  constructor() {
    this.mcp = new Client(
      { name: "mcp-client-typescript", version: "1.0.0" },
      { versionNegotiation: { mode: "auto" } },
    );
  }
}
```

The `versionNegotiation` option controls how client and server agree on a protocol version. With `mode: "auto"`, the client probes `server/discover` and falls back to the `2025-11-25` handshake. The SDK's default is `'legacy'`, so a client gets the probing behaviour only by asking for `"auto"`.

The wrapper's other fields divide the state. `mcp` and `transport` make up the connection. `tools` holds tool definitions in the Anthropic TypeScript SDK's `Anthropic.Tool` type. `messages` keeps the conversation as `Anthropic.MessageParam` entries, which lets Claude answer follow-up questions.